Sixteen freee areas have detailed API references and usage guides in one Claude skill: accounting, HR and labor, invoicing, man-hour management, sales, IT management, fixed assets, receivables management, accounts, outsourcing (contractor) management, surveys, business opening, personnel evaluation, employee master, tax filing, and Sign (electronic contracts). The skill that covers them is freee-api-skill, included in freee's official plugin in the Claude plugin marketplace.